A team running large classification or extraction jobs on Claude Haiku 5.5 (`claude-haiku-5-5`) can pay half the base price for both the tokens it sends and the tokens the model generates. The reduction is 50%, and it is not limited to one side of the request. The way to get it is to submit the requests through the Batch API.